**Linting, agent review, standards check and report in one command**

A single Claude Code slash command can review a file in four phases. With `allowed-tools: Bash(node:*), Read` in its frontmatter, it first runs a plugin script on the file passed as `$1`:

```markdown
!`node ${CLAUDE_PLUGIN_ROOT}/scripts/lint.js $1`
```

After that static analysis it launches a code-reviewer agent, then uses a coding-standards skill for validation. Finally it compiles the findings following the template `@${CLAUDE_PLUGIN_ROOT}/templates/review.md`, where the variable holds the plugin's absolute path. The plugin-dev plugin's command-development skill offers this command as its example of a multi-component workflow.